**Symptom guide: long Messages requests that fail in the Anthropic Go SDK**

**No request reaches the API, and the error mentions streaming.** The SDK estimated the possible duration of a non-streaming Messages request from `MaxTokens`, found it over 10 minutes, and declined to send it. The text reads `streaming is required for operations that may take longer than 10 minutes`. Switching to `client.Messages.NewStreaming()` is the recommended fix.

**The same error persists after adding `context.WithTimeout`.** Context timeouts have no effect on this check. Code that must remain non-streaming passes `option.WithRequestTimeout()` directly to the client or the request. Any non-zero duration works, but it should be long enough for the response.

**A 30-minute request timeout is set, yet the attempt ends at 10 minutes.** The default HTTP client waits no more than 10 minutes for response headers, on all Claude API requests and regardless of the timeout. Supply a client of your own alongside the timeout:

```go
client := anthropic.NewClient(
	option.WithRequestTimeout(30*time.Minute),
	option.WithHTTPClient(&http.Client{}),
)
```

**A non-streaming call with a large `MaxTokens` fails with no response from Anthropic.** Some networks might drop a connection after it has been idle for a while, and a request timeout cannot prevent that. This risk is the reason streaming is preferred to raising timeouts.

**A stream stops after a quiet stretch.** Total length is not the default cause. The 10-minute timeout for non-streaming Messages attempts and the 10-minute header wait place no cap on how long a stream lasts, so it can run beyond 10 minutes. By default, though, a stream that has started fails when 5 minutes pass with no data, a limit that `option.WithStreamIdleTimeout()` changes.